**Preparing support staff for a quoted linking code**

Support teams for an app using linked billing, in beta under Claude Platform OAuth, may hear from people who were told to get in touch and cite an error code. That request comes from `auth.claude.com`, and it is made before the redirect reaches the app, in the case where the person's organization already has a connection through a different profile of the same app. The code they quote is `user_profile_already_linked`.